**Which fix applies when two features cover the same stop**

Two sets of instructions can describe one stop in a Claude response: one from another feature's guidance, and one from the troubleshooting fixes for resuming turns. The deciding question is whether the request turned resumption on. If it did, follow the resumption fixes and set the other steps aside. The feature in question is Resumable Messages, a Claude Platform beta whose header value is `resumption-2026-10-08`.